**The link was part of my message, so why did Claude ask to fetch it?**

*I added a connected document to my Cowork message, and the URL is right there in the doc. I thought anything I send counts as approved.*

Not everything in a message counts the same way. For messages you send on your computer to a Cowork task running there, Claude asks before it fetches a link that is only in a connected document whose text is part of your message. It also asks when the link is only in a quote, a comment, or page data added to your message.

In **Manual** mode, links that you type or paste in the message box yourself are fetched without asking. This holds for the latest Claude Desktop version, and not every account has the prompt.